Being vetted by the Model Context Protocol (MCP) project does not remove the duty to disclose AI assistance. Some contributors have been checked for deep understanding of the project and for the domain expertise needed to direct AI agents well, and on that basis they may use AI in their contributions. They still declare that use under the same rules as everyone else. The MCP AI Contribution Policy calls this group maintainers and trusted collaborators.